**Q: I heard that some of the data partners have plugins of their own, apart from Anthropic's Claude for Financial Advisors plugin. True?**

That's true. The README for Anthropic's Claude for Financial Advisors plugin said that some partners also offer their own plugins, and it named three. BlackRock was launching one for Advisor Center at the time of writing, joining plugins that S&P Global and LSEG already had. BlackRock also appears in the README's connector table, where its connector brings Advisor Center's portfolio analytics, model portfolios and investment research resources to advisors through Claude.